**Q: I've learned to keep descriptions minimal with Seedance R2V so the reference image dominates. Does the same habit carry over to Sora 2 in QuickDesign?**

It doesn't. According to the QuickDesign skill in the anthropics/claude-plugins-community repository, verbose descriptions dilute the reference in Seedance R2V (Seedance 2.0 reference-to-video), but Sora 2 Image-to-Video (`sora2-i2v`) works differently. Sora 2 has no `@Image1` label to lean on, that is, no tag that anchors the prompt to a reference image, so the written description of the subject and setting does carry weight in the result.

The skill's guidance for Sora 2 prompts is to "Keep it descriptive but tight." Describe the subject and the setting properly, and keep the wording compact while doing so.